**I asked Claude Tag the exact same thing in `#platform-eng` and in a general channel and got much further in the first. Is it because of my permissions?**

No, the channel makes the difference. In a Slack channel, Claude Tag's reach comes from the connectors, repositories, and plugins that an admin applied. The admin can apply them to that channel, to its workspace, or to all of Slack, either directly or through a bundle. If `#platform-eng` has more applied to it, an identical request can accomplish more there. Access is configured once, and everyone in the scope can use it immediately with the same capability, so a teammate asking in `#platform-eng` gets what you got. Your personal claude.ai connectors are separate, and Claude uses them only for your own tasks after you allow it.